A solar installer connects Claude to Salesforce for quoting. The developer listed the login host as a permitted destination, yet Claude's calls for customer records go out with no token.

The setup is an `oauth2_jwt_bearer` credential in the Claude Tag API (beta, Claude Enterprise only), which exchanges a signed JSON Web Token for an access token. Its `allowed_hosts` list names the hosts that receive the credential. The token endpoint's host isn't needed there, since the exchange request comes from Claude Tag rather than from Claude.

The missing entry is a different host. Salesforce's token response includes an `instance_url`, and whenever a response has one, the access token is sent only to the host in that URL. Unless `allowed_hosts` includes that host, no request receives the token. The developer should add it, resending `private_key` because the update widens what the credential matches.